**`modern-network-http.json` in the MCP Inspector's test servers**

`test-servers/configs/modern-network-http.json` configures an MCP Inspector test server for the modern (2026-07-28) error taxonomy. It serves four tools, one per error class, and each produces a real HTTP status plus a JSON-RPC error body: `trigger_header_mismatch` (`-32020`), `trigger_missing_capability` (`-32021`), `trigger_unsupported_version` (`-32022`) and `trigger_method_not_found` (`-32601`). Once the test servers are built, this command starts it from the root of the Inspector repository:

```bash
node test-servers/build/server-composable.js --config test-servers/configs/modern-network-http.json
```